Some prompt injection attacks are never seen by the model under test: the actions it takes in the browser can keep it from ever meeting the malicious instructions. Anthropic noted this in its August 2026 evaluation results for Claude in Chrome, where such attacks are said not to "reach" the model. One model's behavior resulted in a lower number of attacks reaching it, while its percentage of successful attacks was the highest. That model was Claude Opus 4.5.